**Rolling Claude out in Office through a company's own AWS account**

A logistics firm's IT lead wants 400 staff to use Claude in Excel and Word, with requests going to the company's Amazon Bedrock account. She had planned three separate jobs: build the AWS pieces by hand, write the add-in manifest (the XML file that configures the add-in), and arrange admin consent.

The `claude-for-msft-365-install` plugin covers all three. It configures and deploys the Claude for M365 Office add-in across organizations that connect through a third-party platform: an LLM gateway, Amazon Bedrock, Google Cloud Vertex AI or Microsoft Foundry. One guided flow provisions cloud resources for the Bedrock direct or Vertex AI direct path, generates the manifest and obtains admin consent. She installs the plugin and starts that flow from inside Claude:

```
/claude-for-msft-365-install:setup
```

When the wizard completes, the add-in is ready for tenant-wide deployment.